**Worked example: audio and a Spanish transcript from Zoom RTMS**

A developer wants an app to receive the audio and transcript of meetings held in Spanish through Zoom RTMS. The values below come from the RTMS troubleshooting guide in the Zoom Plugin, a partner-built Claude plugin kept in the anthropics/knowledge-work-plugins repository.

**Requesting the media.** The handshake field `media_type` is a bitmask with AUDIO as 1, VIDEO as 2 and DESKSHARE (screen share) as 4. The value `5` would bring audio plus screen share and `32` would bring all media, but this app needs only audio plus transcript:

```javascript
media_type: 9  // Audio + Transcript
```

**First test: silence.** No audio data arrives. Such a gap has three causes: a wrong `media_type` in the handshake, no participants speaking, or audio not enabled in the meeting. The value `9` already includes AUDIO (1), so the developer checks the meeting's audio settings and waits for a participant to speak.

**Second test: a slow start.** Audio now flows, but there is a noticeable delay before transcription stabilizes. The cause is Language Identification (LID), under which RTMS auto-detects and auto-switches languages. Because these meetings use one fixed language, the developer sets a source language and turns LID off.

**Picking the ID.** Language IDs for `src_language` include 9 for English, 4 for Chinese (Simplified), 20 for Japanese, 21 for Korean and 28 for Spanish. The Spanish configuration is:

```javascript
transcript: {
  content_type: 5,
  src_language: 28,  // Spanish
  enable_lid: false  // Fixed language, no auto-switch
}
```

An English-only meeting would use the same block with `src_language: 9`.